Structures and prompts, rather than clear answers, are what one webinar on claude.com promises its attendees, on the grounds that careers are a personal topic and each person has to work out what makes sense for them. Its description contends that people always owned their careers, that a hot market made thinking about this seem unnecessary, and that it now has to be thought about. The session is "DRI-ing Your Career" (DRI is short for Directly Responsible Individual), dated October 13, 2026. Its speakers voice their own views, not Anthropic's.